Single-turn steering of adaptive thinking, Claude's choice of whether and how long to reason on a request, is done at the end of the user message. Closing with `Please think hard before responding.` asks for more reasoning on that turn, and closing with `Answer directly without deliberating.` asks for less. The cached prompt is left as it is.